**`required` inside a Claude tool's `input_schema`**

`input_schema` is a JSON Schema object that describes the arguments Claude should pass when it calls a tool through the Claude API. Its `required` list marks which properties are mandatory. The `create_calendar_event` tool from Anthropic's tutorial defines five properties: `title`, `start`, `end`, `attendees` and `recurrence`. Only the first three are listed in `required`, which leaves `attendees` and `recurrence` optional.

```python
"required": ["title", "start", "end"],
```